The file `report-template.md` belongs to the earnings-preview-beta skill in the S&P Global partner-built plugin, which is kept in Anthropic's GitHub repository anthropics/financial-services. It holds the HTML template that serves as the foundation for a single-company earnings preview report. The template is not used unchanged. Its data, charts and narrative content are customized from the research gathered in Phases 1-5 of the skill. The full path is `plugins/partner-built/spglobal/skills/earnings-preview-beta/report-template.md`.